**Recognizing a thread ID and its fields in Managed Agents**

An ID that starts with `sthr_` identifies a thread, while `sesn_` marks the session ID stored in that thread's `session_id`. Both appear in the example response of List Session Threads, a beta Managed Agents endpoint of the Claude API. Code that parses it should allow null for `archived_at`, `parent_thread_id` and `workflow_run_id`. The same object also carries `agent`, `created_at`, `updated_at`, `status`, `stats` and `usage`, and it labels itself with `type: "session_thread"`.